`ClientBuilder::from_env()` is the starting point for configuring a Claude API client in code with the Anthropic Rust SDK (beta). Settings are chained onto the builder, and `.build()?` produces the client. The `api_key()` method sets the key, while `.base_url("https://gateway.example.com")` directs the client to a different address, such as a gateway.

```rust
let client = ClientBuilder::from_env()
    .api_key("my-anthropic-api-key")
    .build()?;
```